For a quarterly adoption report, Luis wants to know how many slide decks, spreadsheets and web pages his consulting firm has created with Claude. He has been guessing from titles.

Each Artifact returned by `GET /v1/compliance/apps/code/artifacts` in the Claude Compliance API carries an `artifact_type` field that he can group by. Built-in types appear as `claude_docs` (Claude Docs), `claude_slides` (Slides), `claude_design` (Design), `claude_design_systems` (a design system), `claude_motion` (Motion), `claude_dashboards` (Dashboards) and `claude_sheets` (Claude Sheets).

Two values need care in his report. The value `code` marks a page or site that was not made from an Artifact type, whichever Claude product it came from, for example Claude Code, chat or Cowork. He therefore cannot count `code` entries as Claude Code usage. The value `other` marks an Artifact made from a built-in type that the list does not name yet.